Approval came through on Tuesday for the profile behind a menu-translation service, and the team wants to point live restaurant traffic at it that afternoon. Nobody has yet seen evidence that the setup works end to end.

The service runs on Claude Platform with Enterprise Frontier Safeguards (EFS), using one user profile for the whole application along with a key and bucket the team holds. Verification belongs in exactly this gap, after the profile is approved and before real traffic starts. The team sends test requests through the workspace with EFS on, each carrying the profile's ID in the `anthropic-user-profile-id` header. It then looks in its bucket and checks that new objects appear. Those new objects are the sign to look for before the restaurant traffic is switched over.